Comparing October 2026 with late November 2026 gives a misleading trend for connector calls if your organization runs Cowork sessions in the cloud (Anthropic-managed environments, not the user's machine). The Claude Enterprise Analytics API omits most successful cloud-session calls for dates before November 9, 2026 and never restates them, so the count steps up on that date with use unchanged. Treat the latest available day with care too, since it can stay low until the next day's data comes in. The user activity field involved is `connectors_used_count`, in both `cowork_metrics` and `chat_cowork_unified_metrics.sessions`.